**Q: I assumed QuickDesign bills Sora 2 by the second, so a 12-second clip costs three times a 4-second one. Is that how it works?**

That assumption is mistaken. QuickDesign prices Sora 2 Image-to-Video (`sora2-i2v`) by duration lookup, meaning each supported length has its own fixed price in credits. According to the QuickDesign skill in the anthropics/claude-plugins-community repository, 4 seconds costs 40 credits, 8 seconds costs 65 credits and 12 seconds costs 95 credits. Three times the 4-second price would be 120 credits, so the 12-second clip comes in below that.

The skill calls this pricing "linear-ish" and notes that it is cheaper per second than Seedance 2.0 R2V, the reference-to-video model, at 1080p.